A support tool has a scripted opening exchange that a human wrote, and it wants Claude to pick up from there. The Claude Messages API allows this, since earlier turns with the `assistant` role don't have to come from Claude. The script goes into `messages` ahead of the customer's real question. Care is needed only at the end of the list, because assistant text in the last position falls under the rules for prefilling Claude's response, and models other than Claude 4.5 and earlier return a 400 error for a prefill.